While a turn is held up by long-running hooks, an app on the Claude Agent SDK for TypeScript receives a periodic sign of life, added in version 0.3.323. A `tool_use_id` that starts with `hook-` marks such a message, and its `tool_name` is the hook event rather than a tool. Looking up its `parent_tool_use_id` may find no tool call. The message is the `tool_progress` heartbeat.